**Q: Our MCP server is a small internal thing on plain HTTP with a homemade auth scheme. How far is it from accepting agent identities from Claude Managed Agents?**

It needs changes. Workload authorization grants (beta, available by request), the JWTs that let an agent obtain an access token under its own identity, place three requirements on the MCP server:

1. It implements MCP authorization, specification version 2025-11-25. Anthropic discovers your token endpoint through the metadata this defines.
2. It uses the streamable HTTP transport.
3. It has a public `https` URL on the default port.

A homemade scheme misses the first, and an internal plain-HTTP address misses the third. Check your transport against the second. You also need an OAuth authorization server to verify the grants.